# Five customers, one bad minute at `auth.claude.com`

Suppose the token endpoint misbehaves while Anthropic's Python sample for Linked billing (Claude Platform OAuth, beta) is refreshing five customers' OAuth tokens. Before each send, the sample saves a hold, a flag meaning that the refresh token might be spent. These settings govern the timing:

```python
REQUEST_TIMEOUT = httpx2.Timeout(10, connect=2)
SECOND_REQUEST_DEADLINE_SECONDS = 4  # keep this under the 10-second read timeout
```

**Customer A: no connection within 2 seconds.** `httpx2.ConnectTimeout` occurs on the first request. Nothing was sent, so the hold is removed and the exception is re-raised. `httpx2.ConnectError` would end identically.

**Customer B: a `503` with `retry-after` and top-level `"type": "error"`.** That combination is a refusal, and nothing was revoked. The original tokens are saved back and `httpx2.HTTPStatusError` reaches your code, which waits and tries later. A first-request `429` takes this path too.

**Customer C: a bare `503` after 1 second, then a `429`.** Without both marks, the sample's `is_lost()` check treats the `503` like any other `5xx`, which can follow a refresh that succeeded. The same request is resent at once. The `429` now gets no lenient treatment, because any non-`200` status on the second request keeps the hold.

**Customer D: a dropped connection after 2 seconds, then a connect failure.** The drop came after the request left, so one resend is attempted. It can't connect, yet the first request might have worked. The hold remains and `RefreshOnHoldError` is raised.

**Customer E: silence for 10 seconds.** The read timeout fires well past the 4-second deadline, so no resend happens. Raising the deadline above 10 would break that protection.

After C, D or E, pause other customers' refreshes and test a single one before resuming. The sample leaves that step to you.